# Migration checklist: adding async tools to an existing Managed Agents integration

Teams that already run Claude Managed Agents sessions (beta, header `managed-agents-2026-04-01`) can check these items before adopting async tools, where the agent starts scripts and the scripts make the tool calls.

**Event handling needs no new cases.** Async tools introduce no status, stop reason, or event type. What moves is the timing of status changes. A thread remains `running` while the agent responds, a script computes, or the server runs a call, even if a different call is waiting on you. The session is idle only once no thread is `running`.

**Limit values mostly stay as they were.** The single exception is the time limit for a call that becomes an MCP Task. Two kinds of counting deserve a second look:

- Limits on a script's output and on its calls' results add up over the entire life of the script.
- Limits on a turn keep counting across messages. A turn lasts until no script is open, unless a stop ends it, and a message that the agent reads before then continues the same turn.

**Timeouts carry over.** `bash` gets about 5 minutes. An MCP tool gets about 4 minutes, or about 5 if the MCP server keeps streaming its response. Other tools run by `EnvironmentWorker` or the session tool runner get 325 seconds in the latest SDK version. A custom tool call that your code answers without either helper has no time limit of its own.

**Some failures leave no event.** Calls are a script's only route to files, the network, and credentials. A tool call that the agent makes outside a script doesn't run and produces no event; the agent receives an error. A call to a tool the session lacks, such as one you removed, ends the same way. Calls to tools of an MCP server that the API couldn't use also fail, but those can have events.